A general manager setting up a small plant has no final labor figure yet, only a budget assumption, and quotes are due this week.

The Claude for Manufacturing plugin allows a marked placeholder: a stand-in the plant records during the `onboarding` setup skill along with its assumption, as in this example:

```markdown
- **Labor rate:** placeholder 62.00/hr - assumed from the FY25 budget, not confirmed
```

A placeholder is a valid rate. Skills price on it, label every affected line and the cost sheet "placeholder rate — not confirmed", and keep the item by name on the gaps list, the plant's list of what is still missing. Because it is not the plant's real number, it is not a sensitive value and may sit in the readable config, the gaps list and the setup summary. When the real value arrives, the rate becomes **confirmed** (or *set in environment*) and drops off the gaps list.